Brand DNA is a feature of the QuickDesign CLI (@quickdesign/cli) that pulls brand information from a website. It works in two ways. It can scrape a site's colors, fonts and logo, or it can run the full Brand DNA extraction, which is streamed by Claude and covers the brand's voice, audience and offer. The Claude-streamed extraction takes the site's URL:

```bash
quickdesign brand dna https://kizik.com
```